Roots, Sampling, and Logging are three Model Context Protocol (MCP) features that specification revision 2026-07-28 deprecated, a change recorded as SEP-2577. Deprecation did not switch them off. All three remain fully functional for the length of the deprecation window. The guidance for new implementations is different: a client or server being written now should not add support for Roots, Sampling, or Logging, since the features are scheduled for removal.